Marcus maintains internal tooling in Go and wants to check which plugins a group of settings has, then change them. He types `New` and `Delete` in his editor, and autocomplete offers neither.

He needs the beta `Plugins` resource for Claude Tag bundles in the Anthropic Go SDK. `client.Beta.Organization.ClaudeTag.Bundles.Plugins` has only two methods, `Get` (HTTP GET) and `Update` (HTTP POST), and both address `/v1/organizations/claude_tag/bundles/{bundle_id}/plugins`. Each takes a context, the bundle's ID as a string and a params struct, and each returns `*anthropic.BetaClaudeTagBundlePlugins` along with an error. With `client` as his SDK client, and `update` filled in before the second call:

```go
var query anthropic.BetaOrganizationClaudeTagBundlePluginGetParams
current, err := client.Beta.Organization.ClaudeTag.Bundles.Plugins.Get(ctx, bundleID, query)

var update anthropic.BetaOrganizationClaudeTagBundlePluginUpdateParams
changed, err := client.Beta.Organization.ClaudeTag.Bundles.Plugins.Update(ctx, bundleID, update)
```

Because `current` and `changed` share one type, Marcus can print both with the same function.